Claude Cowork is listed in Anthropic's Claude product matrix, a table comparing it with Chat and Claude Code, as best for cross-app knowledge work that touches files and multiple tools. The matrix says it runs in the Claude desktop app. Its primary users are knowledge workers, and the matrix names six kinds: analysts, PMs, operators, researchers, marketers and lawyers.